# Plugins and marketplaces in Claude Desktop v18.57950.1

In third-party (3P) deployments of Claude Desktop, administrators list plugin marketplaces under the key `allowedPluginMarketplaces`, and an entry can be marked to install automatically. Version 18.57950.1 (2026-12-08) widened what automatic installation covered in two ways.

The first concerned private repositories. A marketplace in a private repository that has a credential and installs automatically no longer needed a commit SHA, and it followed the newest version. The change reached existing configurations: entries of this kind that were already marked automatic started to install after the update.

The second concerned where a plugin lives. A marketplace can list plugins stored in other repositories. Automatic marketplaces began to install those too, when the repository was on github.com, gitlab.com, bitbucket.org or the marketplace's own host. Pinned and `url` marketplaces had a narrower rule, covering only plugins with a full commit SHA in `sha`.

People also found plugins in a new place. The 3P notes for this release changed Customize to a single Plugins page, where plugins, connectors and skills are listed together.

An installed plugin does not always run all of its parts. In Code sessions, the same release tied plugins to the organization's setting for local MCP servers. Where the organization turns those servers off, most plugins' local servers don't start, and the session says so. A hook that checks actions through such a server depends on that server running, and administrators were told to change any hook of this kind before updating.